When an application wants a session thread's events delivered as a stream rather than as a list, the Claude API's beta endpoints for Amazon Bedrock provide a GET route for it. The request substitutes the session's identifier for `{session_id}` and the thread's identifier for `{thread_id}` in this path:

```
GET /anthropic/v1/sessions/{session_id}/threads/{thread_id}/stream
```

That route, recognizable by its last segment `/stream`, is the endpoint named Stream Session Thread Events in the beta Amazon Bedrock reference.